An office manager who is also an Owner of a Claude Team plan receives a plugin file from a contractor. He tries to add it to the company's plugin marketplace in Organization settings > Plugins & skills, and the upload is rejected.

Three causes are common for organization plugin uploads in Claude. The file may be larger than 200 MB, it may not be a valid ZIP file, or the marketplace may already contain 1000 plugins. He checks the size and format first. If the marketplace is full, removing unused plugins makes room.

A fourth cause applies only when skill and plugin scanning is turned on for the organization: the scan can flag a plugin for malicious content and reject it. In that case he reviews the stated reason, gets the issue fixed, and uploads the plugin again.